**What a team needs before Claude monitors autonomously**

An agent that starts from a metric breach needs a structured way to hand its finding back into the pipeline, and the `intent.md` file supplies that. Its actions need a boundary, which hooks provide. Claude-accelerated PR reviews should already be in place. Finally, the tier with the most autonomy invokes a rollback, so CI/CD must have a rollback path. Claude Academy's AI-native SDLC playbook lists these four items as the prerequisites for its monitoring loop in Stage 6: Maintain.